The 2026 State of AI Agents Report, from Anthropic, lists five ways organizations used coding agents. Leading development, with humans reviewing code and setting strategy, ranked first at 42%. Building complete features with limited human review followed at 40%. Guiding critical architecture decisions and writing boilerplate code with snippet suggestions each drew 35%, and writing small code snippets and getting code suggestions drew 32%.